**In what order do I roll out several Claude API cost changes: biggest saving first?**

No. Sorting by expected saving has two jobs: it picks which cost levers (individual changes that lower spend) deserve a try, and it shows where to spend your eval budget. The rollout order is fixed separately. Begin with the free wins, the changes that cut cost without lowering output quality, such as prompt caching and trimming input and output tokens. Effort settings and budgets come next. Model choice comes last.

Suppose your estimates put an effort reduction above prompt caching in dollars. Both make the shortlist, yet caching still goes in first, because effort trades intelligence for cost and caching does not.